# The testdino-releases Skill

TestDino publishes plugins that connect Playwright, CI/CD and AI coding agents to a team's test data through the TestDino MCP server. One piece of the TestDino plugin in the GitHub repository anthropics/claude-plugins-community is a skill called testdino-releases. Its instructions are written in a `SKILL.md` file, and they are meant for use when a user wants to browse, inspect, create or update releases, also called milestones, in a TestDino project. The skill covers four tools: `list_releases`, `get_release`, `create_release` and `update_release`.

The skill sets out a preferred flow of four steps. The first step concerns `projectId`, the identifier of the project. If that value is not known, the skill tells Claude to call the TestDino `health` tool. According to TestDino's README, a user who asks the agent to call `health` should get back their identity, the connector scope and the `projectId` values that can be used in follow-up prompts.

The second and third steps divide reading between two tools. `list_releases` is the tool for discovery, filtering or release lookup. `get_release` is the tool for cases where the user already has a specific `releaseId`, the identifier of one release, or needs the full details of a release.

The fourth step covers changes. For any release change in the project, the skill directs Claude to `create_release` or `update_release`. Two of the four tools therefore read release data and two change it, while `health` appears in the flow only as the call to make when the `projectId` is missing.